A technical writer preparing an onboarding guide for Model Context Protocol (MCP) contributors keeps hearing that certain protocol changes need tests before they count as finished. She wants to cite the origin of that rule and know how far she can rely on its wording.

The proposal to cite is SEP-2484, "Require Conformance Tests for Standards Track SEPs to Reach Final Status". SEPs are MCP's numbered proposals, and this one is of the Process type. Paul Carleton authored it, it was created on 2026-03-27, and its status is Final.

She should add a caution. Having reached Final, SEP-2484 is preserved as a historical record of the design as accepted, and protocol changes made after finalization are not reflected in it. For authoritative requirements, her guide should send readers to the current MCP specification and its changelog.